**How a Claude Code hook script hears about an event and answers**

Marta maintains build scripts for a small game studio. She wants her own shell script to run each time Claude Code is about to execute a command, but she can't see how the script would learn which command it is or how it would answer.

Claude Code hooks fit this. A hook is a user-defined shell command that Claude Code runs at a specific point in its lifecycle, and the two sides talk through four channels: stdin, stdout, stderr and the exit code. When an event fires, Claude Code sends event-specific data as JSON to the script's stdin. The script reads it, does its work, and tells Claude Code what happens next by writing to stdout or stderr and exiting with a specific code.

This `PreToolUse` command reads stdin and logs each Bash command:

```bash
jq -r .tool_input.command >> ~/.claude/bash.log
```